**Checking my understanding: on a Team plan, the extra tokens that Claude Code's auto mode uses aren't billed anymore?**

That's correct for the classifier overhead. Auto mode in Claude Code uses a classifier, and according to Anthropic that classifier consumes a small number of extra tokens per tool call. As of August 7, Anthropic no longer charges Claude Code users on Pro, Max, and Team plans for that overhead.

Two dates are involved, and they are a week apart. The charge for the classifier's tokens ended as of August 7, while auto mode becomes the default for new sessions on those same plans starting August 14. The billing change, as announced, names only Pro, Max, and Team plans.